**Q: Action handler signature in the email-agent demo (anthropics/claude-agent-sdk-demos)? And where do the types come from?**

An action file in `agent/custom_scripts/actions/` exports its logic as an async TypeScript function named `handler`. The first argument is `params`, the second is `context` of type `ActionContext`, and the function returns a `Promise<ActionResult>`. All three types, `ActionTemplate`, `ActionContext` and `ActionResult`, are imported from `'../types'`:

```typescript
import type { ActionTemplate, ActionContext, ActionResult } from '../types';

export async function handler(
  params: { name: string },
  context: ActionContext
): Promise<ActionResult> {
  // read, change and save state, then return the result
}
```

`ActionTemplate` types the `config` that the same file exports. In this example `params` is `{ name: string }`, mirroring the `name` property in that config's `parameterSchema`.